**Q: Which Zoom Contact Center legacy reports don't use the `agent_report` scope, and what do they use?**

Three Legacy Reports endpoints have scopes other than `contact_center:read:agent_report:admin`, according to the granular OAuth scopes reference in the Zoom plugin for Claude, a partner-built plugin in Anthropic's knowledge-work-plugins repository.

List historical detail reports uses `contact_center:read:engagement_report:admin`. The endpoint name doesn't mention engagements, but the scope's resource is `engagement_report`.

List agent's status history reports uses `contact_center:read:agent_status_report:admin`.

List historical queue reports uses `contact_center:read:queue_report:admin`. It differs from the similarly named List historical queue's agents reports, which is one of the endpoints under `contact_center:read:agent_report:admin`.